A robotics startup builds its product through a Claude Console organization and has just bought Claude Enterprise (claude.ai) for its staff. Its platform engineer expects to learn a second interface for managing people, and also wants to sort everyone into teams in both places.

There is one Admin API, a single set of endpoints under `https://api.anthropic.com/v1/organizations/`. Both organization types call the same member and invite endpoints, although they authenticate with different Admin API keys. For Claude Enterprise, that means an Enterprise Admin API key with a matching scope, such as `read:members`.

The team-sorting plan works on one side only. The group endpoints and the read-only custom-role endpoints, such as `GET /v1/organizations/rbac_roles`, are part of the same API but exist only for Claude Enterprise organizations. The reverse also occurs: workspace endpoints are available to Claude Console organizations and not to Claude Enterprise.